After a successful role change through the Claude API's Update User endpoint (`POST /v1/organizations/users/{user_id}`), the caller gets back a description of the member. In the example 200 response this includes an `id` such as `user_01WxYzAbCdEfGhJkMnPqRsTu`, an `added_at` timestamp such as `2024-10-30T23:58:27.427722Z`, the member's `email`, `name` and `role`, and a `type` field set to `"user"`. The returned value is an `OrganizationUser` object.